An old release of self-hosted Claude Managed Agents may refuse a database that an upgrade has migrated. To complete the rollback in that situation, you restore a database backup, which puts the backup in place of the current database and starts the release it came from. The cost is data: client writes made since the backup started don't survive. You can also run a restore while staying on one release, reading both "old release" and "new release" in the steps as the one you run.